Someone reviewing the data handling of a streamed progress line in a Claude Messages API app needs two separate answers. On retention, the answer is eligible for zero data retention (ZDR), subject to the restrictions on Covered Models. On HIPAA, the answer is not eligible, and the first result does not change the second. The feature under review, set with `thinking.display` as `"titles"` and still in beta, is thinking titles.